**`thinking_mismatch_allowed`**

`thinking_mismatch_allowed` is an `input_transformations` entry type in the beta Messages API (header `anthropic-beta: thinking-binding-controls-2026-08-01`). It marks a `thinking` or `redacted_thinking` block that failed the conversation check and was shown to the model anyway, because that check is not enforced for the request. Today its `reason` is always `prefix_binding_mismatch`. That value covers two situations: the conversation preceding the block differs from the one it was created in, or the block has no record of one on a model that requires it.

```json
{"type": "thinking_mismatch_allowed", "path": "messages.3.content.0", "reason": "prefix_binding_mismatch"}
```